**The Admins page in the Claude for Government tenant portal**

The **Admins** page of the Claude for Government tenant portal changed in release 2026.11.19.1. Tenant administrators became able to make any active member a tenant administrator there, and the member no longer had to be made an Owner first. The same release added a second route, adding a tenant administrator by email address, which is available only until single sign-on is connected.